Who should click **Create key** in claude.ai depends on the scopes that the new Enterprise Admin API key needs. For a scope outside the Compliance API, such as `read:analytics`, the person has to be someone free to pick any scope, which in a Claude Enterprise organization is the primary owner. For Compliance API scopes on a key limited to their own organization, an organization owner also qualifies. Creating the key requires one role or the other.